**Simple compaction in brief**

"Simple compaction" names the client-side shape recommended for Claude API models with preserved thinking, such as Claude Haiku 5.5, where replayed thinking must match the history that produced it. The client condenses the conversation into one plain user message and opens the next request with that summary and the new user turn. No older turn and no older thinking is replayed, which leaves the check nothing to reject. Summarizing the last N turns and discarding the rest qualifies too, provided nothing older than the summary is resent verbatim.